Comparing the terms of a contract with standard policy, and flagging the places where they deviate, is a job that an agent built in the Agent SDK workshop (anthropics/agent-sdk-workshop) can take on. The suggested setup combines the `verifier` and `classifier` sub-agents with the `knowledge` and `support` tool categories, both of which already exist in the workshop's library. This contract-review idea is called Deal desk.